**The `pre-commit` hook installed by `check.py`**

`check.py` in anthropics/financial-services self-installs a `pre-commit` Git hook, without Husky or Node, through this setting:

```
git config core.hooksPath .githooks
```

The hook patch-bumps the `version` field in a plugin's `.claude-plugin/plugin.json` so that a branch ends up exactly one patch ahead of `main`. The bump happens once, not on every commit. The field matters because a plugin's `version` gates update delivery to users who have already installed it.